`/bot find messages about project alpha` is the sample command for the chat history search example in "AI-Powered Team Chat Bot with LLM Integration," a use case in the Zoom plugin in the anthropics/knowledge-work-plugins GitHub repository. The example illustrates skill chaining, where several of the plugin's skills each handle one step of a request. The flow has three steps: the zoom-team-chat skill receives the search query, the zoom-rest-api skill searches chat messages, and zoom-team-chat displays the results with links.

```
/bot find messages about project alpha
```